**Protecting MCP round-trip state against tampering**

Confidentiality and integrity are the two properties an MCP server wants for state that travels through an untrusted client. Where tampering is a concern, the recommendation (SHOULD) is to encrypt that state. No algorithm is mandated: AES-GCM or a signed JWT are examples, and the choice belongs to the server, which must still validate the value when it returns. This guidance appears in Model Context Protocol proposal SEP-2322 (Multi Round-Trip Requests, created 2026-02-03, status Final) and applies to the `requestState` field that clients echo on retries.